**Q: I've used the embedded Zoom web client before and am now switching to the full-page one. I assume I still listen with `client.on('user-added', ...)`?**

No, that pattern belongs to Component View. In the Zoom Meeting SDK for Web, the full-page experience is called Client View, and its in-meeting events are subscribed to with `ZoomMtg.inMeetingServiceListener(eventName, (data) => {...})`. The event names differ too. The Zoom plugin's web reference in Anthropic's knowledge-work-plugins repository uses `onUserJoin` and `onUserLeave` for users arriving and leaving, `onUserIsInWaitingRoom` for the waiting room, and `onMeetingStatus` for meeting status changes.

```javascript
ZoomMtg.inMeetingServiceListener('onUserJoin', (data) => {
  console.log('User joined:', data);
});

ZoomMtg.inMeetingServiceListener('onUserLeave', (data) => {
  console.log('User left:', data);
});

ZoomMtg.inMeetingServiceListener('onUserIsInWaitingRoom', (data) => {
  console.log('User in waiting room:', data);
});

ZoomMtg.inMeetingServiceListener('onMeetingStatus', (data) => {
  console.log('Meeting status:', data);
});
```